**Our analysts already have the `kyc-screener` Cowork plugin. I'm assuming the version under `managed-agent-cookbooks` is built from the same thing and isn't a separate rewrite. Correct?**

Correct. In the `anthropics/financial-services` repository, the KYC Screener template in `managed-agent-cookbooks/kyc-screener` has the same source as the `kyc-screener` Cowork plugin. The difference is the surface. That directory is the Managed Agent cookbook for `POST /v1/agents`, meant for a platform team deploying the agent behind its own workflow engine, whereas analysts install the Cowork plugin directly. Each cookbook directory in the repository is a deploy manifest that points to the canonical system prompt and skills of its matching plugin, which keeps one source of truth for both.